Thousands of matches can come back when Claude Code greps for a common function name in a large codebase, and opening files to sort through them consumes context. Anthropic's article "How Claude Code works in large codebases" recommends narrowing results before any file is read, by fetching only the references to the exact symbol in question. That requires installing both a code intelligence plugin for the project's language and the matching language server binary. The mechanism is a running LSP (language server protocol) server.